**Q: My rule engine needs real booleans and integers from ad images, not prose. How does the Claude Cookbook content moderation example get typed values back?**

It uses structured outputs on the Claude API. In "Content policy enforcement with Claude", the Python extraction call passes a JSON schema through `output_config`:

```python
response = _client().messages.create(
    model=EXTRACTOR_MODEL,
    system="You extract facts. You decide nothing about policy; report only what you observe.",
    messages=[{"role": "user", "content": [image_block, {"type": "text", "text": prompt}]}],
    output_config={"format": {"type": "json_schema",
                              "schema": build_extraction_schema(schema, derived_fields)}},
)
```

The output schema is the extraction schema plus the ruleset's derived fields, the ones that the model judges, and `build_extraction_schema` is the notebook's own helper that combines them. The image and the text prompt travel in one user message, and the fields come back typed. The extractor model is Sonnet.